Three columns and four rows hold the per-tier detail of a differentiated math plan, laid out side by side instead of as three stacks of labeled paragraphs. Group A is Below, Group B is At and Group C is Above. Row by row, the teacher sees what each tier is grounded in, its scaffolds or extension (at most 25 words a cell), one specific conferring prompt, and its worksheet tasks (at most 40 words a cell). That single table is the Tier Design section required by the math reference of the `k12-lesson-differentiation` skill in anthropics/k12-teacher-skills.